The credential that your server already holds points to the way it can unlink a customer in the Claude Platform OAuth beta. A server with the operator service account's access token, obtained through Workload Identity Federation under a rule scoped to `workspace:developer` (the default), meets the requirement for the unlink endpoint. That same kind of token also serves for checking a customer's status. A server with the app's client authentication takes the other route and unlinks through `auth.claude.com`.